# Troubleshooting: Claude Code doesn't install the earlier plugin release

**Symptom.** You tagged an older release of your plugin for users whose Claude Code version falls outside the newest release's `engines` range (its supported Claude Code versions), but those users don't get it. First confirm they run Claude Code v2.1.323 or later. Then, for `github`, `url`, `git-subdir`, or relative-path sources, check these causes.

**The compatible tag is too far down.** Only five tags are tried, highest first, so a compatible release must be among your five highest. Pre-release versions are skipped, as are tags equal to or higher than the out-of-range release's version. Raise `version` each time you alter the range.

**The names differ.** Tag lookup goes by the `name` of the marketplace entry. Make it identical to the `name` in `plugin.json`.

**The source is pinned.** Remove `ref` and `sha` from the entry's source. With a relative path, ask users to add the marketplace's git repository without a ref like `#stable`.

**The user has no GitHub SSH key.** This applies to a source written as `owner/repo`, and to a relative path in a marketplace that was added as `owner/repo`. Have the user set `CLAUDE_CODE_PLUGIN_PREFER_HTTPS=1`, which makes the tag lookup use HTTPS.

**Confirming the fix.** Install a Claude Code version, v2.1.323 or later, that the older release supports and the newest does not. Add the marketplace from its git host, make sure the plugin isn't installed yet, and run:

```bash
claude plugin install deploy-helper@your-marketplace
```

Success looks like `Installed 1.4.0, the newest that works on your version`.